Priyanka has shipped a Zoom video app on Windows and has been asked to port it to an Ubuntu server. Before estimating the work, she wants to know which surprises are likely to cost her time.

The video-sdk/linux skill of the Zoom plugin, a partner-built plugin in Anthropic's knowledge-work-plugins repository, lists five critical gotchas for the Zoom Video SDK on Linux:

1. Linux has no Canvas API, so she must use the Raw Data Pipe and write her own rendering.
2. PulseAudio is required for the raw audio functions.
3. The SDK depends on the Qt5 libraries bundled with it, not the system Qt5.
4. Raw data should always use heap memory mode.
5. Docker and other headless environments have no audio devices and need a virtual audio speaker and mic.

Her estimate can give each of the five its own line, since each has a separate fix.